After a colleague's latest change, the Terraform state of a furniture-repair marketplace contains a list of coworkers with their email addresses. The developer who spots it can't recall anyone typing those people into the configuration.

Nobody had to. The change added the `anthropic_organization_users` data source of the Anthropic Terraform provider (in beta). When a configuration uses that data source, or the singular `anthropic_organization_user`, state records the names, emails and roles of organization members. Like other stored values, they are in plain text.

For organization resources, state contains no secrets. It does show which people and which service accounts can act in the Claude Platform organization, because it also holds the layout of workspaces and service accounts and the federation issuers and rules. That is the information the developer should weigh when deciding who gets to read the state.